# Glossary: how Claude Code mods identify and depend on one another

A mod is a plugin extension that makes `$` calls and hooks events, and a noun is something one mod provides for other mods to call. The entries below describe additions in Claude Code 2.1.333 (November 30, 2026).

**`agentId` and `tool_use_id`.** Fields added to `next.origin` on a mod noun's events, so a hook can tell which subagent or tool call asked.

**`consent` and `next.origin.isByPerson`.** Additions under which a prompt sent by `$.prompt.submit` in answer to the user's press, typed command or answer counts as a turn the user started. The same call gained `wait: false`, which puts the prompt into the running turn at its next step.

**`pluginId` and `isOfficial`.** Fields added to `next.origin` on a mod's own `$` calls, the second only where it applies. Mod tests that compare the origin exactly need them.

**`Runs`.** A list in `claude plugin validate` of the commands and servers that a plugin's or marketplace's own files name. The `--json` output gained the names a mod registers and marks calls that may register others.

**Streaming method.** A noun method written as `async function*`. A second parameter with no default is handed `{ signal }`.

**`$.ui.render`.** Draws a component that other mods wrap, restyle or replace. `CommandRow` separately draws a command's slash menu label.

**`Used by`.** A row in `/plugin` listing the mods that call a noun. `/plugin` also gained a Built-in tab, which groups built-in plugins under plain names and shows those an organization's settings lock on or off.